Sofia, a freelance programmer, has reviewed her StockPilot workshop changes and wants to get them onto GitHub, but she doubts that she is allowed to push to Anthropic's repository.

The submit-solution skill in anthropics/cwc-workshops has Claude commit and push with these commands:

```bash
git checkout -b solution/<their-name-or-handle>
git add agent-decomposition/agents/starter/agent.py
git commit -m "Workshop solution: <subagent approach>, <score>%"
git push -u origin solution/<their-name-or-handle>
```

The branch is named after the attendee, so Claude asks for Sofia's name or handle if it does not have one. The commit message records her subagent approach and her eval score. If she lacks push rights to `anthropics/cwc-workshops`, the skill has her fork the repository first with `gh repo fork --clone=false` and push to her fork.